Your AWS account needs a bucket, a KMS key, and IAM roles before it can hold a workspace's Sealed Safety Data under Enterprise Frontier Safeguards, which is in beta. How you create them for customer-owned storage on Amazon S3 is your choice: deploy a CloudFormation stack, apply a Terraform file, or use other tooling and copy the settings from the CloudFormation template. Whichever you pick, the starting point in the Claude Console is the same: open the **Connect storage** dialog and go to **Create in AWS**.